Interim analysis methods in Anthropic's clinical-trial-protocol skill (anthropics/healthcare repository) differ by purpose. Efficacy monitoring uses a group sequential design with O'Brien-Fleming or Lan-DeMets alpha spending, which maintains the overall alpha at 0.05. Futility monitoring follows a conditional power approach and stops the trial if conditional power falls below a chosen threshold, with 20% given as an example. For safety, the Data and Safety Monitoring Board (DSMB) reviews unblinded data, and no formal boundary is set.